**Q: Claude Code won't start over SSH from Claude Desktop, and the settings file error complains about the owner of `/etc` itself. Can I fix it with a recursive `chown`?**

No, don't use `-R`. This check for `/etc/claude-desktop-ssh/settings.json` comes after you've ruled out a contents-only problem and a file system problem that replacing the folder can't fix.

When the details mention the owner or mode of `/` or `/etc`, first find out whether any account other than root owned that folder or was able to write to it. If one did, consider the host compromised and abandon the repair.

If not, correct the owner and mode of that single folder, non-recursively. Any other folder named in the details stays as it is, and the existing `settings.json` gets no `chown` or `chmod`.